**Sandbox is on, base is "fresh". How do I get a worktree that starts from the latest main?**

Fetch first, then use a name you haven't used before. In Claude Code, `"fresh"` is the default value of the `worktree.baseRef` setting, and it branches new worktrees from the repository's default branch on the remote. When you use the sandbox with that base, run `git fetch origin` yourself and pass a new name to `--worktree`:

```bash
git fetch origin
claude --worktree feature-auth-2
```

The new name matters because reusing an existing one reopens that worktree, and Claude Code does not reset a reopened worktree to the default branch while the sandbox is restricting file writes in your session or is enabled in the worktree's or main checkout's `.claude` settings files.